The size check in a sports news bot fails every time, yet the same request succeeds when it is sent for a real answer. The bot lets Claude search the web for scores and reaches a team database through an MCP server.

This is expected on the Claude API. The token counting endpoint, `messages/count_tokens`, returns an `invalid_request_error` for some inputs that the Messages API accepts. These include server tools such as web search, web fetch, code execution and tool search, which means every server tool except the advisor tool. The MCP connector triggers the same error.

For requests that use server tools or MCP servers, the figure comes from the real call. The developer sends the request to the Messages API and reads the `usage` object in the response, which reports the tokens used.